# Porting a self-hosted worker from the Python SDK to TypeScript

Moving a Claude Managed Agents worker between SDK languages changes what the host must provide. This guide follows a team that served its `self_hosted` environment with the Python SDK worker and is switching to the TypeScript one.

## What carries over

The product's status is unaffected by the language. Managed Agents is in beta on the Claude API and on Claude Platform on AWS, and its beta header is `managed-agents-2026-04-01`.

The shell requirement is also shared by every worker, whether CLI or SDK. The host must be Linux or macOS with `/bin/bash` at exactly that path, because the worker's `bash` tool launches that file directly without searching `PATH`. On macOS, the file is the system Bash 3.2, even if a newer Bash comes first on `PATH`.

## What is new

The Python SDK extracts archives with its standard library and needs no additional binaries, as does the Go SDK. The TypeScript SDK has three extra requirements:

1. `unzip` on the `PATH`.
2. `tar` on the `PATH`.
3. Node.js 22 or later.

A machine that ran the Python worker correctly may lack any of them. The lookup rules differ: `unzip` and `tar` are found through `PATH`, while Bash has to be at its fixed location.

```bash
test -x /bin/bash && echo "bash present"
command -v unzip
command -v tar
node --version   # must be 22 or later
```

## What this check leaves out

These commands cover the base host requirements only. If the agent uses memory stores, they bring requirements of their own, and a macOS host has to be prepared before memory stores can be used on it. Treat that as a separate item when developers test the TypeScript worker on Macs.